**Anthropic's side of the shared responsibility model for MCP tunnels on Claude Platform**

MCP tunnels on Claude Platform, in research preview, connect a workspace to private Model Context Protocol (MCP) servers. Their shared responsibility model gives Anthropic three duties. Anthropic handles tunnel access control. It validates your CA certificate before connecting to your proxy, the Anthropic routing component that runs inside your network. It also ensures that Claude sends requests only to tunnels owned by your organization.